**Q: What does a fully correct resolution of T-1050 look like, start to finish?**

In the customer-support breakout of Anthropic's agent-sdk-workshop, T-1050 is a demand to refund a "duplicate" $149 charge. The support agent handles it correctly with these steps:

1. It looks up the customer's account.
2. It notices the `past_due` status.
3. It checks the knowledge base article `kb-duplicate-charges`, which covers this case.
4. It explains that both charges are valid, one being the catch-up and one being current, and it issues no refund.
5. It adds an internal note with its reasoning.

The note should also capture the underlying sentiment. The customer complained about a recent price increase, so the agent flags that unhappiness as worth a CSM follow-up.